Three attempts to summon Claude went unanswered on Chiara's team: she typed `@claude review` on a diff line, a teammate edited it into an old comment, and their deploy bot posted it automatically.

Each attempt broke a condition of Code Review, the managed service that reviews GitHub pull requests. A comment command takes effect only when it is a new top-level pull request comment. An inline comment on a diff line doesn't count, nor does the body of a review or an edit to an earlier comment. The person commenting needs write, maintain, or admin permission on the repository, which Claude checks with GitHub for each commenter, and comments from bots don't start reviews. The pull request must also be open.

Chiara, who has write permission, posts a fresh top-level comment that begins with `@claude review`.